**Reference Sheet: The Seven Tools of the Fathom Plugin for Claude**

The Fathom plugin for Claude appears in the Claude marketplace on claude.com as "Fathom – Your Meeting Intelligence Layer". Its listing presents it as a way to make a user's meeting notes, transcripts and context part of every Claude conversation. Under the heading "Tools", the listing names seven tools, in this order:

```
get_identity
list_teams
list_meetings
get_meeting_summary
get_meeting_transcript
find_person
search_meetings
```

Sorting the names by their opening verb makes them easier to remember.

| Opening verb | Count | Tools |
|---|---|---|
| get | 3 | `get_identity`, `get_meeting_summary`, `get_meeting_transcript` |
| list | 2 | `list_teams`, `list_meetings` |
| find | 1 | `find_person` |
| search | 1 | `search_meetings` |

A second way to sort them is by subject. Four of the seven names contain the word "meeting" or "meetings": `list_meetings`, `get_meeting_summary`, `get_meeting_transcript` and `search_meetings`. The other three, `get_identity`, `list_teams` and `find_person`, name an identity, teams and a person.

The listing says the plugin provides access to meeting summaries, transcripts and action items. Two of those three kinds of material appear directly in tool names, in `get_meeting_summary` and `get_meeting_transcript`, while none of the seven names includes the words "action items". The stated aim of the access is that a user can ask questions and build deliverables that rest on what people actually said during calls.